A finance analyst is preparing a board update. The figures sit in a workbook, the commentary is in a Word document, and the CFO's requested changes arrived by email. So far he has been copying pieces from each window and explaining the project afresh wherever he asks Claude for help.

Claude for PowerPoint shares context with Claude for Excel, Claude for Word and Claude for Outlook. Because of that, a single conversation can span his open deck, workbook, document and inbox. He can treat the board update as one piece of work across those four Microsoft 365 apps and not as four unrelated chats. The PowerPoint add-in is generally available on Pro, Max, Team and Enterprise plans. One thing stays separate: the persistent Instructions he sets in PowerPoint's add-in Settings apply only to PowerPoint, apart from those set in Excel or Word.